**My history cleanup job strips out reminders that Claude no longer reads. They're dead weight, so what's the harm?**

The harm is invalid thinking. A turn-scoped system message in the Claude API (`clear_at: "next_user_message"`, beta header `mid-conversation-system-clear-at-2026-08-21`) stops being read once the next user message arrives, but it is still part of the history. On models with preserved thinking, deleting or rewording it makes the thinking after it invalid, so the request fails the prefix check and can get a 400 error. Have the job leave every reminder in `messages` exactly as sent, cleared or not.

One exception applies: a reminder that holds something you must remove, such as a secret or personal data. Remove that text, then delete every `thinking` and `redacted_thinking` block after the first place it appeared.